**Forum answer: "Three of us, three wishes, one Claude-powered app"**

*Question.* We are a three-person team shipping a recipe-planning assistant on the Claude API. I fix bugs, my cofounder studies user behavior, and our third person tunes the agent. We want OpenTelemetry traces. Which of Anthropic's partner platforms should each of us look at?

*Answer.* OpenTelemetry traces from the Claude API and the Anthropic SDK cover Messages API requests, tool uses and Claude Managed Agents sessions. Each step in a trace is a span. The traces travel over the OpenTelemetry Protocol (OTLP), and several partners are described in terms that match your roles.

For the bug fixer, start with Sentry. Its stated purpose is debugging broken code and misbehaving agents, which are the two things likely to land on your desk. Pydantic Logfire is worth a look too, since it offers production-grade observability for AI and for general workloads.

Your cofounder has two natural candidates. Mixpanel receives Claude OTel traces and ties them to your users. PostHog is described more broadly, as an all-in-one platform for building successful products.

The person tuning the agent should read up on Raindrop, the partner described as offering agent monitoring and simulations, and on LangSmith, an agent engineering platform.

Whichever you choose, decide how the spans get produced. SDK tracing is configured in code, needs no permission, and captures client tools run by the tool runner. API tracing is set up in the Claude Console or with the Admin API by someone with the Admin permission, and it captures each model run within a request, server tools and Managed Agents turns. It works on the Claude API, Claude Platform on AWS, and Claude Models on Google Cloud (Anthropic managed). Setting up both shows a request's SDK and API spans in one trace.